**Helm stop commands for a compromised MCP tunnel**

These `kubectl` and `helm` commands stop a compromised Claude Enterprise MCP tunnel stack installed under the name `mcp-tunnel`. Run them once an Owner has archived the tunnel. With Argo CD, turn off automated sync first. With Argo CD or `kubectl apply`, leave out the `helm uninstall` line.

```bash
kubectl delete deployment,replicaset -n mcp-tunnel -l app.kubernetes.io/instance=mcp-tunnel --cascade=orphan
kubectl delete pod -n mcp-tunnel --grace-period=1 \
  -l app.kubernetes.io/instance=mcp-tunnel,app.kubernetes.io/component=gateway
helm uninstall mcp-tunnel -n mcp-tunnel
kubectl -n mcp-tunnel get pods
```